**Q: Who writes the schema for the Claude API's bash, text editor and memory tools? Me or Anthropic? And who actually runs the calls?**

The work is split. Bash, text editor and memory are client-side tools that Anthropic provides, so Anthropic sets each tool's name, its schema and the pattern in which Claude uses it. You don't design that interface. Execution falls to your harness, meaning the application code that receives Claude's tool calls and carries them out. When Claude emits a shell command, a file edit or a memory write, nothing happens until your code performs it. Anthropic provides reference implementations for client-side tools; for the memory tool, you implement the storage backend yourself.